**Q: We're tightening outbound network rules around our self-hosted Claude Managed Agents server. What does mail need, and how would I notice if we block it by accident?**

The server has to reach the mail server directly, at the host in `mail.host` and the port in `mail.port`. Keep that route open.

Watch for messages that contain `i/o timeout`, `connection refused`, or `lookup`, in the server log or in the output of `check-mail`. All three call for the same checks: confirm that `mail.host` is right, confirm that `mail.port` is right, and confirm that the server can reach them directly. After a fix, restart the server.